**Telling Claude what to do with its notes in this session**

Rafael runs the tech side of a hotel concierge service. He wants the agent to look at a guest's saved room and dining preferences at the start of a chat and to add anything new, and he needs somewhere to put that direction.

Claude Managed Agents (public beta) provides the `instructions` field of a `memory_store` resource. A memory store is a container of text files that persists across sessions. The field is per-attachment guidance: it tells Claude how to use that particular store in that particular session.

```python
memory_resource = {
    "type": "memory_store",
    "memory_store_id": store.id,
    "access": "read_write",
    "instructions": (
        "This guest's room and dining preferences. Check it at the start "
        "of every conversation and update it whenever you learn something new."
    ),
}
```

Here `store` is the guest's memory store. Rafael passes `resources=[memory_resource]` to `client.beta.sessions.create` in the Anthropic Python SDK. The store's own `description`, set at creation, says what the store is for.